"Summarize the attached report," plus the report itself, reaches a verdict server as one user message holding two content blocks:

```json
{
  "role": "user",
  "content": [
    {"type": "text", "text": "Summarize the attached report."},
    {"type": "attachment", "file_name": "q2-report.txt", "media_type": "text/plain", "size_bytes": null, "text": "Q2 revenue grew 14% quarter over quarter..."}
  ]
}
```

The second one, carrying the file's name, media type, size field, and text, is the `attachment` block. An AI security server finds it under `messages` in the prompt frame of Inference hooks (Claude Enterprise only).